**How to Handle Type Under the canvas-design Skill**

These steps collect the typography instructions that the canvas-design skill, in Anthropic's anthropics/skills GitHub repository, gives Claude when it makes a PDF or PNG artwork.

**Step 1: Cut the words to the essentials.** The skill's principles hold that a design philosophy is an aesthetic worldview expressed through design, and that space, form, color and composition carry the ideas in place of paragraphs. Text therefore stays sparse and never lengthy, and it works as a visual element.

**Step 2: Let context set the scale.** Minimal, visual-first text can mean whisper-quiet labels or bold typographic gestures. The skill's own contrast is a punk venue poster, which might have larger and more aggressive type than the identity for a minimalist ceramics studio. Most of the time, the font should be thin.

**Step 3: Find the fonts.** Use different fonts when writing text. Search the `./canvas-fonts` directory, and download and use whatever fonts the design needs.

**Step 4: Make the type part of the art.** For abstract art, the instruction is to "bring the font onto the canvas, not typeset digitally."

**Step 5: Check the layout.** Whatever the scale of the text, nothing may fall off the page and nothing may overlap. Each element must sit inside the canvas boundaries with proper margins, and all text, graphics and visual elements need breathing room and clear separation. The skill calls this non-negotiable for professional execution.